**I use Raindrop to monitor my agent. Am I right that its MCP server only lets me look at issues from my coding assistant?**

No, its reach is wider than issues. Raindrop's MCP server, offered as a plugin in the Claude marketplace, lets you query five kinds of Raindrop data directly from the coding assistant: events, signals, issues, conversations and memory. Raindrop describes this as having your whole Raindrop org in the assistant. Direct querying is one of two routes that Raindrop describes. The other is handing the investigation to Raindrop Triage, which Raindrop calls its expert investigator for AI applications.